**Cache lifetime for subagents and background work**

*We lean heavily on subagents and workflows in Claude Code. Can their prompt cache duration be tuned on its own?*

Use `subagentPromptCacheTtl`. Despite the name, it reaches beyond subagents: it governs how long the prompt cache holds all the requests Claude Code makes outside the main conversation. That includes subagents, workflows, and Claude Code's own background and helper requests, such as compaction and session titles.

```json
{
  "subagentPromptCacheTtl": "1h"
}
```

Valid values are `"5m"` (five minutes) and `"1h"` (one hour, with each cache write billed at a higher rate than at five minutes). Put it in a User, Project, Local or Managed settings file. The key requires Claude Code v2.1.242 or later.